The page limit in Claude's PDF support is an upper bound, and a request can run into trouble below it. A dense PDF, one with many small-font pages, complex tables, or heavy graphics, can fill the context window first. A request with a large PDF can also fail under the page limit, and uploading through the Files API does not rule that out. The suggested remedy is to split the document into sections. For large files, downsampling the embedded images can help as well, because Claude processes each page as an image.